Organizing resources, streamlining access controls, and setting custom limits on spending and on request rates at a finer level of detail are tasks that face a developer who runs multiple Claude deployments. Anthropic grouped these capabilities into one feature of the Anthropic API Console, announced on September 10, 2024. The feature consists of unique environments that Anthropic named Workspaces.